**I run a small shop and I'm new to Anthropic's small-business plugin. When business-pulse looks for trouble, at what point does a late invoice or a quiet deal count?**

There are fixed cutoffs for both. In its risk-flagging step, the business-pulse skill has Claude scan the ledger, meaning your accounting system, for invoices more than 30 days past due. Each flagged invoice is listed with the customer, the amount and the number of days overdue. On the sales side, Claude checks HubSpot for two kinds of deal: those with no activity in 7 or more days, and those whose close date has already passed while the deal is still open.